**Getting an EventBridge event when a Redshift statement ends**

A caller who wants EventBridge to carry news of a statement's completion can ask for that at submission time. The Amazon Redshift Data API then publishes an event once the statement has finished. The request is made through one flag on the `ExecuteStatement` action, which Anthropic's redshift plugin in the claude-tag-plugins repository lists in its action reference as `WithEvent`:

```json
{
  "ClusterIdentifier": "my-cluster", "Database": "dev", "DbUser": "me",
  "Sql": "SELECT * FROM t WHERE id = :id",
  "Parameters": [{"name": "id", "value": "42"}],
  "WithEvent": true
}
```